Some failures stop a Claude Managed Agents (beta) scheduled deployment from firing again on its cron schedule. An archived environment and an archived vault are two examples: session creation cannot recover, so the trigger logs a failed deployment run and the deployment gets paused. The kind of error can be read from the deployment itself as well as from the run, because the failed run's `error.type` is mirrored in the deployment's `paused_reason.error.type`.